**Can a Claude Tag channel job DM people or post to a private channel?**

*"I'd love our channel's scheduled report to go straight to my director's DMs, and also to our private leads channel. How do I word that?"*

No wording will get that result. Claude Tag won't send a channel job's output to another channel that is private or externally shared, nor to a DM or group DM, and it doesn't message individuals directly. One exception exists: the person who set up the routine (the standing job) gets a completion or failure notice from Claude, provided their Slack account is connected to their Claude account. The supported alternative destination is another public channel in the same workspace, when the job's channel is public and Claude has been added to the target.